None of the transcripts from a gym workout planner on the Claude API mention warm-up sets, so the paragraph about them in the system prompt looks like dead weight. The developer proposes deleting it in the next eval round.

Transcripts are weak evidence for a deletion. They show what a block of the prompt makes the model do, but not what it prevents or enables without any visible action. The paragraph may be the quiet reason that plans never open with the heaviest lift.

In eval hill-climbing, where an analyzer subagent reads train transcripts and proposes each round's change, a removal proposal therefore carries two predictions. It names the cases expected to recover once the block is gone, and it also names the cases expected to regress. Listing only the recoveries leaves the hidden cost unexamined.